**Is there a special Anthropic package for validating Claude Code self-hosted session tokens, or will a normal JWT library do?**

A normal one works, because the checks map directly onto standard JWT libraries. In Node.js, `jose` takes care of fetching the JSON Web Key Set (JWKS), caching it, and selecting the key by `kid`. In Python, `PyJWT` has a built-in JWKS client:

```python
from jwt import PyJWKClient

jwks = PyJWKClient("https://api.anthropic.com/v1/code/.well-known/jwks.json")
signing_key = jwks.get_signing_key_from_jwt(token)
```

Here `token` is the value of `CLAUDE_CODE_SESSION_ACCESS_TOKEN` with its `sk-ant-cc-` prefix removed. The prefix test and the check that `ccr:role` equals `session_worker` go in your own code. Claude Code self-hosted environments are in public beta on Team and Enterprise plans.